**Three Anthropic resources and the moderation tasks they address**

Anthropic's content moderation guide focuses on moderating user-generated content within an application. The content moderation recipe in the Claude Cookbook, at https://platform.claude.com/cookbook/misc-building-moderation-filter, shows an example content moderation implementation that uses Claude. A third resource, "Mitigate jailbreaks and prompt injections", handles a different task, which is moderating interactions with Claude.